# How to add an action template to the Claude Agent SDK email-agent demo (TypeScript)

Actions are one-click operations shown in the chat of the email-agent demo in anthropics/claude-agent-sdk-demos. Under Actions Specification (v2), each one starts as a template file.

**1. Create the file.** Templates are TypeScript files in `agent/custom_scripts/actions/`, alongside ones such as `archive-old-newsletters.ts`. Shared types come from `agent/custom_scripts/types.ts`, and execution logs are written as JSONL under `agent/custom_scripts/.logs/actions/`.

**2. Export `config`.** It is an `ActionTemplate` and needs `id`, `name`, `description` and `parameterSchema`. The `icon` field, an emoji or icon, is optional. The schema has `type: "object"`, a `properties` map whose entries each carry `type` and `description` (with optional `enum` and `default`), and an optional `required` array.

**3. Export `handler`.** This async function executes the action.

```typescript
import type { ActionTemplate, ActionContext, ActionResult } from "../types";

export const config: ActionTemplate = {
  id: "label_urgent_customer_support",
  name: "Label urgent customer support email",
  description: "Adds a label to an urgent customer support email",
  parameterSchema: {
    type: "object",
    properties: {
      emailId: { type: "string", description: "Email to label" },
      label: { type: "string", description: "Label to add" }
    },
    required: ["emailId", "label"]
  }
};

export async function handler(
  params: Record<string, any>,
  context: ActionContext
): Promise<ActionResult> {
  await context.addLabel(params.emailId, params.label);
  return { success: true, message: "Label added", refreshInbox: true };
}
```

**4. Return an `ActionResult`.** The boolean `success` and the human-readable `message` are mandatory. Add `data` for structured output, `suggestedActions` to propose follow-up `ActionInstance` objects (templates already filled with parameters), or `refreshInbox` to say whether the inbox should refresh afterward.